**Mounting a public GitHub repository with no token (Ruby SDK)**

A public GitHub repository can be mounted in a Managed Agents session with no `authorization_token`, a capability that Anthropic's Ruby SDK picked up on 2026-09-10. Auto mode tool permissions for Managed Agents appeared on that date as well. So did `content_too_large`, an error code of the web_fetch tool, and `external_user_details` on user profiles along with the beta value `user-profiles-2026-09-04`. The release that carried them was anthropic-sdk-ruby 1.70.0.